**We'd rather not run a NAT gateway. Can a Claude apps gateway ECS task start in private subnets without one?**

It can, as long as endpoints replace the NAT gateway. The task needs egress to start, and with no path to AWS Secrets Manager or Amazon ECR it stops with `ResourceInitializationError` before the gateway logs anything. Without NAT, provide all of these:

- an interface endpoint for Secrets Manager
- interface endpoints for ECR
- an interface endpoint for CloudWatch Logs, which the `awslogs` log driver needs at the same startup stage
- an S3 gateway endpoint

The same error also appears when the execution role can't read the three `gateway-` secrets, so confirm that it has `secretsmanager:GetSecretValue` on their ARNs.